**Getting a whole turn from one call when a response stops early**

A Claude API response can end before the turn is done: it runs into `max_tokens`, the server times out, or it stops with `pause_turn`. Python code that wants the finished turn back from one call can leave the continuation requests to the SDK. The Anthropic Python SDK component for this is `BetaAutoResumeMiddleware`, which issues another request picking up at the stopping point.

Check the request's shape first. If it uses `stop_sequences`, an output format, a strict tool or a small `max_tokens`, the API is unable to resume it in most cases.

```python
from anthropic import Anthropic, BetaAutoResumeMiddleware

client = Anthropic(middleware=[BetaAutoResumeMiddleware(max_resumes=3)])
```